A podcast-production tool has a transcript-cleaning agent and a show-notes agent. The developer wants a lead agent to draw on both, to hold the show-notes agent at version 4, and to list itself as a helper too.

Claude Managed Agents (beta, header `managed-agents-2026-04-01`) covers all three wishes with `predefined_agents`, an optional list inside a `multiagent_20261001` config. Enabled `subagents` and enabled `workflows` each accept their own list, with a maximum of 20 entries. An entry takes one of three forms: a plain agent ID string, an object `{type: "agent", id, version?}` whose `version` is optional, or `{type: "self"}`.

```json
"multiagent": {
  "type": "multiagent_20261001",
  "subagents": {
    "type": "enabled",
    "predefined_agents": [
      "agent_abc123",
      { "type": "agent", "id": "agent_def456", "version": 4 },
      { "type": "self" }
    ]
  }
}
```

The forms can be mixed in one list, as they are here.